Marta runs a small bakery and only looks hard at her cash when something goes wrong. She would like a warning a little before each month closes without having to remember to ask for one.

The cash-flow-snapshot skill in Anthropic's Small Business plugin, published in the GitHub repository anthropics/knowledge-work-plugins, can run on a schedule. The skill produces a 30/60/90-day cash flow forecast with confidence bands and named risk flags, and its monthly preset is a cash heads-up before the month turns.

Marta will not find a separate scheduling command in the plugin for this, because none exists. Scheduling is a property of the cash-flow-snapshot skill itself, and what arrives each month is the same forecast she gets when she asks for one.